**Briefing: Anthropic's Default Advice on Choosing a Claude Model**

*Document.* Michael Segner wrote "Claude models explained: choosing the best model for your use case," an Anthropic article dated July 24, 2026.

*Recommendation.* The article's default was to begin with the most intelligent generally available Claude model and to use effort level to dial in performance and cost. As use cases arise that are more sensitive to latency or cost, a team can test lower-tier models until it finds the right fit.

*Cost reasoning.* A higher price-per-token does not always mean a higher cost-per-task. The article stated that more intelligent models often have the lower cost-per-task, especially at lower effort levels, since more capable models often need fewer turns and less thinking time to get most tasks right.

*Diagnostic reasoning.* Beginning with a smaller model can make it harder to tell model failures apart from setup failures.

*Role of effort.* Effort level is a second lever on quality, speed and cost, alongside the choice of class. Anthropic says the best possible performance comes from higher-class models at higher effort, and that higher-class models at lower effort can sometimes be more efficient than smaller models.

*What separates the classes.* Field of work is not the divider, and Anthropic does not recommend one class for finance and another for science. Every Claude model is trained to excel in areas like coding, agentic tasks and knowledge work. Classes differ mainly in how hard a problem they can reliably carry, and in what that capability costs in price and speed.

*Alternative route.* Some organizations begin with the most cost-effective model and move up through the classes until the quality bar is met. Anthropic's documentation on model selection includes both directions.